**Timeline: onboarding an owner who uses QuickBooks**

This sequence follows the smb-onboard skill in Anthropic's Small Business plugin (GitHub repository anthropics/knowledge-work-plugins) for an owner whose first connector is QuickBooks. The recipe in this case is `cash-flow-snapshot`, the skill run that demonstrates value for an accounting ledger.

**The connector goes live.** QuickBooks is the first ledger, so the checklist has Claude read the organisation record with `company_info` ahead of the recipe. Country, currency and financial year end are the three locale fields, and Claude is to fill them from what the connector exposes without asking the owner.

**QuickBooks may report a gap.** A status of `profile_info_required` signals that business_name or industry is missing. The instruction is to collect the missing information and use the `quickbooks-profile-info-update` tool, supplying the business name from interview question 1 ("What kind of business do you run? Give me the one-liner."). This is one of two connector-specific setup notes in the checklist, the other being for HubSpot. Both are described as technical steps that one connector needs before its recipe can run, not as vendor preferences.

**The recipe runs.** With the QuickBooks profile completed, Claude proceeds to `cash-flow-snapshot`. The status is never a reason to skip it.

**The profile is stored.** Claude is told to write the owner profile to the Cowork session memory directory under the heading `## Business context`. That heading and the field names stay exactly as specified, since all other skills find the section by matching the heading. If there is already a memory file, only the `## Business context` section is appended or updated, and everything else in the file stays as it was.